**Why a generated plugin may not load in a Claude Code session**

If a Claude Code session is launched from the directory that a plugin's command printed, or from somewhere beneath it, the plugin isn't loaded for that session. That same directory also can't be moved or removed while the plugin is installed, because each startup reaches the plugin's files through links that point into it. Both constraints belong to link mode, which a marketplace entry selects with `"mode": "link"` on a `command` plugin source (a shell command that outputs the plugin directory's path). Claude Code refuses that mode on Windows.